**I'm new to legal automation tools. If my firm hooks Smarter Drafter up to Claude, do I have to learn some special command language, or can I just say what I want?**

You can just say what you want. The Smarter Drafter MCP, the plugin's connection for Claude, links Claude to your firm's document automation engine, and drafting happens through natural conversation. You start by describing the document you need in an ordinary prompt. According to the plugin's Claude marketplace listing, the documents drafted this way are ready for clients and for the courtroom. Claude takes your description, finds the matching automation in your Smarter Drafter account, and asks for whatever else it needs.